**Q: I was going to keep my user's shopping cart in the MCP session so each tool call on the same connection can see it. That's how it works, right?**

Not in version 2026-07-28 of the Model Context Protocol (MCP) specification. MCP has no protocol-level session there, so your server cannot count on implicit per-connection state to link one tool call with the next.

The recommended design, which is non-normative guidance, is to make the state explicit. Offer a creation tool that returns a handle, meaning an identifier for the stored state, and have your other tools accept that handle as an argument on later calls. For your cart, one tool creates it and returns its identifier, and the tool that adds items takes that identifier as input. The same approach fits an open browser context or a database transaction.